**Computing an expiry date for Claude batch data**

*Our dashboard shows a "data available until" date for each message batch. I compute it as `ended_at` plus 29 days. A reviewer flagged it. What's wrong?*

The starting timestamp is wrong. The Message Batches API, which processes Claude Messages requests asynchronously, stores request and response data for up to 29 days counted from batch creation. Use `created_at` plus 29 days.

The difference matters because processing time comes out of that window. A batch that takes 20 hours to process reaches its limit 20 hours earlier than your current formula shows. Once 29 days have passed since `created_at`, the results are no longer available for download, so a date based on `ended_at` could tell users they have time left when they don't.